# Prompt review: a bug-fix request for Claude Tag

An engineer drafted this Slack message for Claude Tag, which takes bug reports from Slack to draft pull requests, and asked a teammate to review it before posting it in the bug's thread.

```text
@Claude fix this bug
```

**Comment 1: the repository is missing.** Add a phrase such as "in acme/data-pipeline". When the prompt names the repository, it is cloned before work begins.

**Comment 2: the steps and the deliverable are unstated.** Spell out that Claude should reproduce the bug described in the thread, fix it, and open a draft pull request, which is a proposed code change put up for review.

**Comment 3: nothing says when the work is finished.** Write a definition of done, a statement of the conditions that complete the task. "Done means CI is green and the PR links back here" gives the session a finish line that it can check its own work against.

The revised message:

```text
@Claude in acme/data-pipeline, reproduce the bug in this thread, fix it, and open a draft PR. Done means CI is green and the PR links back here.
```

**Follow-up question from the author: whose name goes on the pull request?** It is authored by the Claude GitHub App, the identity Claude has on GitHub, and so is anything else Claude opens there. Reviewers find it in the regular review queue next to the team's other pull requests, with a link to the Slack thread that it came from.